On Team and Enterprise plans, an Owner adds connectors (remote MCP servers on claude.ai) for the organization and members connect them. So when Claude Code can't match an address, search claude.ai/customize/connectors and connect the connector if it's there. Otherwise, an Owner, or you if permitted, adds it under Organization settings > Connectors, and you repeat the command. This is the response when `claude mcp add --web` prints `Claude Code couldn't check this address` or `Claude Code didn't find that address`. The related message `claude.ai doesn't list` means waiting until the organization adds the connector, then trying again.